Oleg does most of his work in a Bash terminal on Windows and would like to compile his video app there without opening Visual Studio. His attempts stumble on paths.

The Zoom plugin's Build Errors Guide for the Zoom Video SDK for Windows, in Anthropic's knowledge-work-plugins repository, gives this pattern for running MSBuild from Git Bash:

```bash
MSYS_NO_PATHCONV=1 "/c/Program Files/Microsoft Visual Studio/2022/Community/MSBuild/Current/Bin/MSBuild.exe" \
    YourProject.vcxproj \
    /p:Configuration=Release \
    /p:Platform=x64 \
    /t:Build \
    /verbosity:minimal
```

The prefix `MSYS_NO_PATHCONV=1` prevents path conversion issues. MSBuild.exe is called by its full path in quotes, and any path with spaces has to be escaped or quoted. Oleg replaces `YourProject.vcxproj` with his own project file. The remaining switches request a Release build for x64 with minimal output.